**claude.ai connectors in the desktop app's local and SSH sessions**

The Claude desktop app delivers claude.ai connectors (MCP servers from claude.ai) to Claude Code in-process in its local and SSH sessions. Two controls govern them there: `blocked` entries in the organization's connector tool controls, and `disableClaudeAiConnectors` in managed settings. That setting counts only from managed settings that reach the session and needs Claude Desktop v6.6395.0 or later. Some connectors that Anthropic adds with no sign-in, such as Claude Docs, stay on.

```json
{
  "disableClaudeAiConnectors": true
}
```